**Q: DNS and TLS look healthy, but the Inference hooks test still won't go green. What else can fail?**

In Claude Enterprise Inference hooks, **Test connection** also depends on how your AI security server, the endpoint that returns allow or deny verdicts, replies:

- **Timeout:** no verdict came back within the timeout.
- **Non-200 status:** verdicts must arrive as HTTP 200. Redirects aren't followed and count as failures.
- **Unparseable response:** the server responded, but the body isn't a valid verdict.

A fourth result, **Signing secret required**, concerns your claude.ai configuration. Your organization has no signing secret, so the test would be sent unsigned. Click **Generate secret** under **Request signing**, then run the test again.